Source attribution in the `/chronology` skill of Anthropic's litigation-legal plugin (repository anthropics/claude-for-legal) means that every timeline entry is tagged with where its event came from. For events extracted from retrieved documents, the Sources column records the file path, Bates number, MCP connector or declared document-storage source. An event or date that can't be traced to a retrieved document gets an inline tag instead: `[web search — verify]` for something like a public-record event found online, `[model knowledge — verify]` for a fact recalled from model training data, or `[user provided]` where the user stated the fact in-session.